Kenji writes internal tools for a chain of bike shops. He has three outside servers to connect, and each one's documentation describes a different way to prove who is calling. He has to pick correctly for each, and he does not want his keys showing up along the way.

MCP Connections - Automations.app, a Claude marketplace plugin made by Automations.app, includes a skill for this decision: mcp-auth-method-selection. It chooses or reviews a documented external MCP authentication mechanism, and it does so without exposing secrets.

Four kinds of mechanism are named in its listing: OAuth, custom header API keys, bearer tokens and truly public tools. The skill applies in either direction. Kenji can use it to choose a method for a server he has not connected yet, or to review a method already picked. In both cases the mechanism is one the external server documents.